Who should write the summary when recent turns and their reasoning need to carry on? If application code writes it, the thinking in the retained turns now sits after different messages than the ones it originally followed, and the prefix check on models with preserved thinking (such as Claude Opus 5.5) fails it. That holds anywhere the check runs, even in an app that never uses on-demand compaction. Keeping the thinking means letting the Claude API produce the summary, through compaction, a beta feature enabled by the `compact-2026-09-04` header.